**Only the tools cache was kept: likely causes**

When a Claude API request still reads its tool definitions from the prompt cache but has to rewrite both the instructions and the conversation history, something at the system tier changed. The obvious suspect is a reworded or dynamically filled top-level system prompt. If that text is identical, check three settings that invalidate the same two caches without touching the prompt wording: the `speed` value, the web-search toggle and the citations toggle.